A product marketer types long, step-by-step instructions to Claude in her Google Doc: move this sentence, delete that clause, then look at the third paragraph of page two. Writing the instructions takes nearly as long as editing.

Claude for Google Workspace, the sidebar extension for Docs, Sheets, and Slides, works best when she states the outcome she wants and lets Claude figure out the steps. A single request does the job: "Rewrite the executive summary so it leads with the recommendation and fits in one paragraph."

She also does not need to describe locations in words. Selecting text, cells, or a slide before sending the message points Claude at that specific part of the file. In a deck, she could select a crowded slide and ask Claude to split it. The extension is in beta for Pro, Max, Ultra, Team, and Enterprise plans.